**I pasted the standard Claude sign-in sample into our connector's authorization server. What must I edit before it's correct?**

Five things change in the sign-in request that goes to `auth.claude.com` during connector sign-up. "The random value" below is the key under which you saved Claude's request to your server.

- Use the redirect URI that points to your authorization server.
- Replace the sample's generated `state` with the random value.
- Keep your `nonce` and code verifier under that same random value.
- Reuse nothing from Claude's request.
- Drop `offline_access` from `scope`, since a new sign-in that includes it can end your product's refresh token for the person.

Signing in with Claude is a Beta Service, so endpoints and parameters can change, and it might not be suitable for production use.